**Our backend engineer is busy until next sprint. Can I make real progress on a Claude agent in the meantime without programming?**

Yes. For Claude Managed Agents, the Claude Console has a visual interface where you create an agent, configure it and test it before any code is written. You can choose the model, write the system prompt, add MCP servers, tools and skills, and then run test sessions, adjusting the configuration interactively as you go.

Code enters at the end. Once the agent works as you expect, it is run from your application through the API: your engineer copies the agent ID and the environment ID from Console and references them when creating sessions. Keep in mind that Managed Agents and the Console agent builder are both in beta.